**How big can one workflow run get on self-hosted Claude Managed Agents, and how do I cap the cost?**

With the defaults, a single run can start 1,000 agents and can last about a day. A workflow run is the background execution of a script that an agent wrote under dynamic workflows, a beta feature.

To limit the cost, have your clients set a session budget on every session whose agent has workflows. The budget's amount is given in cents, so "500" means $5. Expect some overrun: agents that are running when the budget is reached finish their current model request.